Where an end customer's `uprof_` user profile ID belongs, and whether it counts at all, depends on how you reach Claude. The usual location on the Claude API is the `anthropic-user-profile-id` header. The request body takes the header's place when the platform is Amazon Bedrock. The ID is disregarded in sessions run with Claude Managed Agents.